**Q: Halfway through a Claude Managed Agents session I realized it needs another MCP server. Do I have to edit the agent and start over? And can I attach another vault at the same time?**

The server can be added without touching the agent. While the session is `idle`, `sessions.update()` can replace `agent.tools` and `agent.mcp_servers`. The change is a session-local override: it applies to that session, and the agent object stays as it was.

Vaults, which hold the credentials for MCP (Model Context Protocol) servers, are different. `vault_ids` is create-only, so an existing session can't have it changed. If the new server's credential lives in a vault that wasn't attached at creation, create a new session that lists that vault in `vault_ids`.